Joint analysis is how Claude handles several images in one API request, which suits comparisons, questions about differences and sequences like document pages. In the Python SDK, one `user` message alternates labels and `image` blocks and ends with the question; `image1_data` and `image2_data` hold base64-encoded PNGs.

```python
client = anthropic.Anthropic()
message = client.messages.create(
    model="claude-opus-5-6",
    max_tokens=1024,
    messages=[
        {
            "role": "user",
            "content": [
                {"type": "text", "text": "Image 1:"},
                {
                    "type": "image",
                    "source": {"type": "base64", "media_type": "image/png", "data": image1_data},
                },
                {"type": "text", "text": "Image 2:"},
                {
                    "type": "image",
                    "source": {"type": "base64", "media_type": "image/png", "data": image2_data},
                },
                {"type": "text", "text": "How are these images different?"},
            ],
        }
    ],
)
print(message)
```